In-house users normally never see any matter handling when they triage an AI use case, since workspaces default to disabled (`✗`) for them and practice-level context applies. A question appears only when workspaces are enabled but there is no active matter:

```
Which matter is this for? Run `/ai-governance-legal:matter-workspace switch <slug>` or say `practice-level`.
```

Claude decides between these paths by checking `## Matter workspaces` in the practice-level CLAUDE.md, following the use-case-triage skill in the ai-governance-legal plugin of Anthropic's claude-for-legal repository.